**Q: The plugin definitely loads in `claude plugin eval`, but `Δ` sits near zero and my `tool_used: Skill` grader keeps failing. I assume my eval setup is wrong and I should rewrite the cases?**

Keep the cases. This combination is usually a real finding about your Claude Code plugin. `Δ` compares the runs with your plugin against the no-plugin baseline, and a `tool_used` grader checks whether a given tool was called. When the plugin loaded, `Δ` is near zero and the `tool_used: Skill` grader fails, the likely explanation is that the skill's `description` doesn't trigger on the way the prompt is phrased.

Adjust the skill's `description`, then re-run the same suite to see whether the grader passes and `Δ` moves.